**Calling Archive Workspace on the Claude API with curl**

Archive Workspace is called on the Claude API host `api.anthropic.com` with a POST that has no body. The curl command sets `Content-Length: 0`, sends `anthropic-version: 2026-10-21`, and passes the API key as a Bearer token in the `Authorization` header. `$WORKSPACE_ID` is the ID of the Workspace to archive.

```bash
curl https://api.anthropic.com/v1/organizations/workspaces/$WORKSPACE_ID/archive \
    -X POST \
    -H 'Content-Length: 0' \
    -H 'anthropic-version: 2026-10-21' \
    -H "Authorization: Bearer $ANTHROPIC_API_KEY"
```